**Okay, my Go `client` is built with a SPIFFE token provider. How do I send Claude a message and print the answer? I'm new to this SDK.**

In the Anthropic Go SDK (`github.com/anthropics/anthropic-sdk-go/v2`), call `client.Messages.New`. This request goes to Claude Opus 5.6 through the `anthropic.ModelClaudeOpus5_6` constant:

```go
message, err := client.Messages.New(ctx, anthropic.MessageNewParams{
	Model:     anthropic.ModelClaudeOpus5_6,
	MaxTokens: 1024,
	Messages: []anthropic.MessageParam{
		anthropic.NewUserMessage(anthropic.NewTextBlock("Hello, Claude")),
	},
})
if err != nil {
	panic(err)
}
for _, block := range message.Content {
	if textBlock, ok := block.AsAny().(anthropic.TextBlock); ok {
		fmt.Println(textBlock.Text)
		break
	}
}
```

The reply is a list of content blocks in `message.Content`. The loop tests each one with `block.AsAny().(anthropic.TextBlock)` and prints `textBlock.Text` from the first text block. The call carries no token, because the client obtains credentials through your provider.